Two developers share the code of a hotel group's booking agent. One returns bare tool results and marks problems with `is_error: true`. The other, who added a slow group-rate calculation, writes a `status` value on every result. A reviewer asks whether Claude is receiving two different signals.

On the Claude Messages API, the two styles line up exactly. A `tool_result` block with neither `status` nor `is_error` means the same as `status: "completed"`: the call has ended. A block with `is_error: true` means the same as `status: "failed"`: the call has ended with an error.

The styles can't be mixed inside one block. A block with both fields isn't allowed, even when it says `is_error: false`. Only `status: "running"` has no older equivalent. It makes a call async on Claude Opus 4.8 and newer models, and it requires the `wait_20261101` wait tool.